**Q: Can I make `between_tools` our default thinking setting across every Claude model we call?**

No. `thinking: {type: "between_tools"}`, which turns thinking off on Claude Sonnet 5.5, works on that model alone. Every other model returns 400 `"thinking.type.between_tools" is not supported for this model.`

Even on Claude Sonnet 5.5, the Claude API returns a 400 in three situations:

- Effort is `xhigh` or `max`. Use `high` or below, or enable thinking.
- `display`, `budget_tokens` or `block_binding` appears beside it.
- Effort changes per message, which gives an error like `messages.N: output_config.effort 'low' differs from the 'high' in effect before it; ...`.

Apply the setting only to Claude Sonnet 5.5 requests, with nothing else in the `thinking` object and a constant effort.